Contract review falling from 2 hours to 30 minutes, or customer service agents handling 13.8% more inquiries per hour, illustrates how a pilot can document time saved and productivity gained. Data extraction at 95% accuracy, error rates below 5%, or first-pass approval rates for AI-generated content illustrate how it can check AI outputs against organizational standards. These figures are examples offered in Anthropic's Enterprise AI Transformation Guide, which calls the first kind efficiency measures and the second kind quality metrics.